The ip-legal takedown skill in anthropics/claude-for-legal supplies set wording for the good-faith belief statement, the fifth of the six §512(c)(3)(A) elements it requires in a DMCA takedown notice. The sentence, adapted from the statute, reads: "I have a good faith belief that use of the copyrighted material described above is not authorized by the copyright owner, its agent, or the law." The wording appears in Step 6 of send mode, where the notice is drafted.